The beta header `managed-agents-2026-04-01` applies to Claude Managed Agents permission policies, the settings that control which agent, MCP and custom tool calls can run. The feature is in beta on every platform that offers it: the Claude API, Claude Platform on AWS, Claude Models on Google Cloud (Anthropic managed), and Amazon Bedrock. Some behavior differs on Amazon Bedrock. For example, an agent toolset or MCP toolset sent there with no policy gets `auto`, or `always_ask` where `auto` isn't available.